**Switching clouds without passing a client (commerce-agents)**

A developer moving one of Anthropic's commerce-agents to Bedrock, Vertex AI, Foundry or a company gateway might look for a client object to swap. That works for the Messages API runtimes, which take a `client` argument, but one runtime path has no HTTP client to replace. On that path the platform choice comes from environment variables read by the Claude Code CLI, a process launched by `claude-agent-sdk`. This is how the repository's Agent SDK runtimes work.